Running `/clear` or `/compact` in Claude Code, or starting a session, alters the part of the request known as project context, where CLAUDE.md, auto memory and unscoped rules sit. Loading a different set of tool definitions alters the system prompt layer instead, and each new turn alters the conversation layer. Other triggers exist too, but these are the usual reasons that a layer of the request differs from what the prompt cache holds.